**Q: I figured nothing leaves the server until I hit send on a resumed session. Clicking one in the `/resume` list is harmless, right?**

Selecting it already moves data. When you pick a session saved on a Linux or macOS SSH host with `/resume` in Claude Desktop (6.28899.6 or later, on Amazon Bedrock), Claude Desktop copies the whole conversation to Claude Code's store on your device before you send anything. The copy includes the conversation's subagent files and every `agent-*.jsonl` file in the same project folder, which Claude Desktop doesn't check. Your first message starts a second transfer: from then on, the Claude Code engine sends the earlier conversation, including tool results, to Amazon Bedrock.